**Q: I added `transcripts_storage` to the `inference_data_privacy` block of my `anthropic_beta_workspace`, and the apply came back with a 400. What might I be missing?**

Check whether Anthropic has enabled the feature for your organization. In the Anthropic Terraform provider, some members of `inference_data_privacy` on `anthropic_beta_workspace` depend on that. Before you set `transcripts_storage`, or give `safeguards_storage` an `external` value, Anthropic must have enabled your organization for External Storage. Setting `human_review` has its own prerequisite: Anthropic must have enabled your organization for human review control. If the relevant enablement isn't in place when you set one of these members, the apply fails with a 400.